Mei-Ling's LLM gateway already tracks how much each analyst at her bank has used. She wants those figures to appear inside Claude Desktop and needs to know what shape to send.

Her gateway isn't a Claude apps gateway, so it answers Claude Desktop's `GET /api/oauth/usage` request itself. The reply is HTTP `200` with the requesting user's limits as JSON:

```json
{
  "limits": [
    {"kind": "session", "percent": 42, "resets_at": "2027-01-05T15:00:00Z"},
    {"kind": "weekly_all", "percent": 18, "resets_at": "2027-01-11T00:00:00Z"},
    {
      "kind": "spend",
      "group": "monthly",
      "percent": 54,
      "resets_at": "2027-02-01T00:00:00Z",
      "is_active": true
    }
  ],
  "extra_usage": {
    "is_enabled": true,
    "monthly_limit": 50000,
    "used_credits": 27140,
    "utilization": 54,
    "currency": "USD"
  }
}
```

This example describes an analyst who has used 42% of a 5-hour limit, 18% of a weekly limit, and 54% of a $500.00 monthly spend limit. The analyst sees those limits under **Settings > Usage**. Claude Desktop doesn't make the request when users authenticate with a static API key or the `x-api-key` auth scheme.